How far your own encryption key reaches at Anthropic is a matter of workspace versus organization. A Claude Enterprise organization gets exactly one key at most, and it covers the whole organization. Protection is per workspace on Claude Models on Google Cloud (Anthropic managed), Claude Platform on AWS, and Claude Platform, where reusing a key across multiple workspaces is allowed. Which data is covered differs by product too. These rules define the scope of customer-managed encryption keys (CMEK).